Before her after-school game club installs anything, Priyanka, a librarian who runs the sessions, wants an inventory of what an RPG Maker helper for Claude actually contains, so she can plan which parts to show the teenagers.

For the Living World Kit Lite for RPG Maker plugin by oasis-b, the marketplace listing names three kinds of content. The first is Living World Lite, which runs on the user's computer. The second is a skill called `rpg-maker-project`, meant for use when someone works on an RPG Maker MV or MZ game. The third is a set of five slash commands:

```
/bug-hunt
/explain-map
/plugin-audit
/trace
/world-map
```

In that order, they find bugs, walk through one map, check the project's plugin list, follow a switch, variable, item or quest through the game, and diagram how all maps connect.